**Glossary: five Claude Managed Agents terms for Go programmers**

Each entry ties a term to its form in the Anthropic Go SDK, where Managed Agents calls belong to the beta namespace `client.Beta`.

**Agent version.** A fixed state of an agent, which is the reusable object that holds the model, system prompt and tools. A version is immutable. When an update changes the agent, a new version is created and nothing is rewritten in place.

**Archive.** The operation behind `client.Beta.Agents.Archive`, whose arguments are the context, the agent ID and an empty params struct. A caller that only cares about success drops the result:

```go
_, err = client.Beta.Agents.Archive(ctx, agent.ID, anthropic.BetaAgentArchiveParams{})
if err != nil {
    panic(err)
}
```

**Params struct.** The final argument of a call, with a separate type per method. `Agents.Update` takes `anthropic.BetaAgentUpdateParams`, `Agents.Versions.ListAutoPaging` takes `anthropic.BetaAgentVersionListParams`, `Agents.Archive` takes `anthropic.BetaAgentArchiveParams`, and `Sessions.Events.Send` takes `anthropic.BetaSessionEventSendParams`.

**Union.** A struct in which an `Of...` field selects the variant. A text message to a session, which is started from an existing agent, uses two levels. The `Events` slice contains `anthropic.BetaManagedAgentsEventParamsUnion` values with `OfUserMessage` set. Inside that message, the `Content` slice contains `anthropic.BetaManagedAgentsUserMessageEventParamsContentUnion` values with `OfText` set.

**Stream-first.** The ordering rule for a session's SSE (server-sent events) stream: open the stream, then send the user message. The stream carries only events that occur after it opens. A program that sends first misses whatever happens between the send and the moment the stream opens.